**Two `model` fields in one Claude request: which one is which?**

*I'm trying the advisor tool in Python and don't know where Sonnet goes and where Opus goes.*

The top-level `model` is the executor, the faster model that does the work. The `model` inside the tool definition is the advisor, the higher-intelligence model that the executor consults. Because the tool is in beta, use `client.beta.messages.create` with the beta header `advisor-tool-2026-03-01` in `betas`. This Python SDK request makes `claude-sonnet-5` the executor and `claude-opus-5-6` the advisor:

```python
import anthropic

client = anthropic.Anthropic()

response = client.beta.messages.create(
    model="claude-sonnet-5",
    max_tokens=16000,
    betas=["advisor-tool-2026-03-01"],
    tools=[
        {
            "type": "advisor_20260301",
            "name": "advisor",
            "model": "claude-opus-5-6",
        }
    ],
    messages=[
        {
            "role": "user",
            "content": "Build a concurrent worker pool in Go with graceful shutdown. Keep it brief.",
        }
    ],
)

print(response)
```